**Watched channels and routines get no disconnect notice**

In a Slack channel that Claude is only watching, or in work that comes from a routine, Claude Tag stays quiet about a lost connection. The notice that begins "I got disconnected partway through and may not have finished" or "I lost my connection" is reserved for threads in which you and Claude are working together, whether the thread sits in a channel or in a direct message. That notice is Claude Tag's disconnect message.